A team member who opens Claude for the first time can find an MCP connector already in place. That happens when an admin has authorized the connector once and the team's existing groups and roles in the identity provider (IdP) grant access to it. This is how enterprise-managed authorization works, a Claude beta announced on June 18, 2026, with Okta as the first supported IdP.